`agent.tool_use` and `agent.mcp_tool_use` calls are never executed by the Claude Managed Agents (beta) TypeScript reference custom tool loop, which only answers them when their state is `ask`. Execution is reserved for `agent.custom_tool_use` calls in state `allow`. In the code, `confirm` asks for approval and `run` executes the tool. A custom call with any state besides `ask`, `allow`, `deny` or `closed` is rejected, and the process exits with code 1.

```typescript
if (state === "ask") return confirm;
if (call.type !== "agent.custom_tool_use" || state === "deny" || state === "closed") return;
if (state === "allow") return run;
return () => Promise.reject(new Error(`Not running ${call.id}: its permission is ${state}`));
```